**Media events in the Zoom Video SDK for Web**

The media events in the Zoom plugin's API reference for the Zoom Video SDK for Web are `device-change`, `device-permission-change` and `network-quality-change`. `device-change` fires when a device is added or removed and carries no payload. `device-permission-change` reports a changed permission with `name` and `state`. `network-quality-change` reports network quality with `level`, `type` and `userId`.

```
device-change             (none)
device-permission-change  {name, state}
network-quality-change    {level, type, userId}
```